# Design note: choosing record keys for TypeScript Agent SDK hook events

**Goal.** An application stores TypeScript Agent SDK hook inputs and needs a lookup key for each record. This note sets out which event-specific fields can serve as keys.

**`MessageDisplay`.** `MessageDisplayHookInput` offers the most material. It has two string identifiers, `turn_id` and `message_id`, and a numeric `index`. We join those three into the key and store the `delta` string and the `final` boolean as data.

**`Elicitation`.** On `ElicitationHookInput`, `elicitation_id` is optional, so it cannot be the only option. The required fields are `mcp_server_name` and `message`. We use `elicitation_id` when it exists and fall back to the server name. The remaining optional fields, `mode` (`"form"` or `"url"`), `url` and `requested_schema` (`Record<string, unknown>`), are stored when present.

**`TeammateIdle`.** `TeammateIdleHookInput` has the strings `teammate_name` and `team_name`. Only `teammate_name` goes into the key. `team_name` holds the session-derived team name, has been deprecated since v2.1.178, and will be removed.

**Worktree events.** Creation and removal share no event-specific field. `WorktreeCreateHookInput` supplies `name`, while `WorktreeRemoveHookInput` supplies `worktree_path`. We key each record on its own field.

```typescript
const displayKey = (i: MessageDisplayHookInput) =>
  `${i.turn_id}/${i.message_id}/${i.index}`;
const elicitationKey = (i: ElicitationHookInput) =>
  i.elicitation_id ?? i.mcp_server_name;
const idleKey = (i: TeammateIdleHookInput) => i.teammate_name;
const createKey = (i: WorktreeCreateHookInput) => i.name;
const removeKey = (i: WorktreeRemoveHookInput) => i.worktree_path;
```

**Known limit.** The fallback keys are not unique, since several elicitations from one MCP server would share `mcp_server_name`. The application adds its own counter in those cases.